A folder that the agent should consult but leave unchanged can be listed as read-only in Claude Desktop on third-party (3P). During a task in the Claude tab, the agent may look through and search that folder, and it cannot alter the contents. Administrators should not count on the same guarantee in Code sessions: in those that are not SSH remote sessions, the restriction binds only Claude's file tools, and shell commands are not held to it. The setting is `"mode": "ro"` on the folder's entry in the `allowedWorkspaceFolders` managed configuration list.